A construction-software company has Claude Opus 5 answer questions about dense floor plans. Its prompt was written with thinking, the model's reasoning before an answer, turned off. Now the developer is upgrading to Claude Opus 5.5 and needs to know whether that history matters.

It matches a listed topic. "Prompting Claude Opus 5.5" on Claude Platform covers differences from Claude Opus 5 in five areas:

1. effort calibration
2. prompts written for thinking disabled
3. user-facing progress updates
4. safeguard refusals
5. tools for complex visual inputs

The second item describes her prompt exactly, and the fifth relates to the floor plans. Model-specific guides explain where a single model behaves differently and what to change in a prompt, so she should read the Opus 5.5 guide before turning to the general techniques that apply across current Claude models.